**Is there a Claude plugin for looking at how our Threads account is performing?**

Yes. Threads Insights - Automations.app is a plugin in the Claude marketplace, made by the developer Automations.app. It supplies a set of analytics skills for Threads. According to its listing, those skills cover post and account insights, follower growth, audience breakdowns, link attribution, content testing, and organic performance reporting. A team that wants to examine individual posts, understand who makes up its audience, or test different kinds of content is the sort of user the plugin addresses. The marketplace page has an "Add to Claude" button for adding it.